**Q: I thought the Go SDK couldn't create Claude Tag Bundles. Is that still true?**

Not since late December 2026. Version 2.27.0 of the Anthropic Go SDK (anthropic-sdk-go), released 2026-12-22, added support for creating and renaming Claude Tag Bundles. The same release added support for Claude Tag Bundle credentials and domains.

An earlier step came in version 2.22.0 (2026-12-14), which added read-only repositories to Claude Tag Bundles. Choose your minimum version by what the program does: read-only repositories need 2.22.0 or later, while creating a Bundle, renaming one, or working with its credentials and domains needs 2.27.0 or later.